**Meta Ads by OG: running Facebook and Instagram advertising from Claude**

Meta Ads by OG: Facebook & Instagram Ads is a plugin listed in the Claude marketplace on claude.com. It connects a user's Meta ad account to Claude so that Facebook Ads and Instagram ads can be run from Claude. The marketplace page carries an "Add to Claude" link.

The plugin's listing describes both creation and upkeep. On the creation side, a user can make campaigns, ad sets and ads from Claude. On the upkeep side, the user can manage budgets, audiences and creatives. Two behaviours in the listing govern how this work reaches the ad account. The first is that new campaigns start paused, so a campaign built through the plugin is not running at the moment it is created. The second is that account changes show a preview first, so the user sees a change before it is made.

Under the heading "What's included", the marketplace page names one component, `meta-ads`, which it describes as "Meta Ads (Facebook and Instagram) with Opus Growth". The description of `meta-ads` repeats the three objects that can be created, namely campaigns, ad sets and ads, and then names particular kinds of ad: Instagram post ads, click-to-WhatsApp ads, Messenger ads and Instagram Direct ads. It goes on to list lead forms, audiences, pixels and conversions among the things that the component covers.